**Testing an idea when everyone nearby agrees**

Hamid coaches a youth football club and wants to move training from weekday evenings to Saturday mornings. His two assistant coaches nod at everything he proposes, and he suspects the parents will raise objections that he has not thought of. So far he has tried arguing both sides alone in a notebook.

Claude, Anthropic's AI assistant, can act as a debate or brainstorming partner. A person can bounce ideas off Claude, have it help generate different viewpoints, get recommendations from it, and generally converse with it. Hamid might begin with, "I want to move training to Saturday mornings. Argue against me." Next he can ask, "How might a working parent, a teenage player, and a volunteer coach each see this?" Once the viewpoints are laid out, he can ask Claude what it recommends and keep talking the plan through.